**Runbook: finishing a `terraform destroy` that halts at a federation rule**

Use this runbook when you tear down a configuration built with the beta Anthropic Terraform provider on the Claude API and the run ends in an error at a service account or federation resource, such as `anthropic_federation_rule`.

1. **Leave the state alone.** A login or federation profile that has no `org:admin` scope can't see these resources. Destroy, like plan and apply, stops on reaching them and keeps them in state. Nothing in that error shows that they were deleted, so `terraform state rm` is the wrong way to get past it.

2. **Find an organization admin.** The login below works for no one else. It also makes `admin` the active `ant` profile, so record the profile that `ant profile list` marks `*` first.

   ```sh
   ant auth login --profile admin --scope org:admin --base-url https://api.anthropic.com
   ant profile set base_url https://api.anthropic.com --profile admin
   ```

   The second command matters when `admin` already existed, since a profile holds on to the base URL from its first login.

3. **Point the managing provider block at that profile.**

   ```hcl
   provider "anthropic" {
     organization_id = var.organization_id
     profile         = "admin"
   }
   ```

4. **Plan before destroying.** If `ANTHROPIC_BASE_URL` names a proxy or gateway, the provider can send the admin token to it, so remove the variable from every Terraform command:

   ```sh
   env -u ANTHROPIC_BASE_URL terraform plan
   ```

5. **Read the plan.** With `org:admin` in place the provider can see the resources. Any that really have disappeared show up as resources to create. Then run the destroy again with the same `env -u ANTHROPIC_BASE_URL` prefix.